### `Your organization doesn’t allow this upload` in Claude Code

`Your organization doesn’t allow this upload` is the message that stops a Claude Code `/big-bets` run. The `/big-bets` command has Claude find and rank high-value jobs in a cloud session, and some runs need to upload your repository. While your organization has the **Allow self-hosted environments** setting turned on, a run that needs that upload halts with this error. The way around it is to make the upload unnecessary: push the repository to github.com and install the Claude GitHub App on it.